**Q: Is there a way to hook Claude up to Google's BigQuery, or would I have to build something myself?**

There is a ready-made listing for it. Google Cloud BigQuery appears in the Claude marketplace on claude.com as an integration that can be added to Claude. The listing lives at claude.com/marketplace/plugins/bigquery-connector and carries the tagline "BigQuery: Advanced analytical insights for agents." The page has an "Add to Claude" link, which opens in a new tab. As the tagline suggests, the listing presents the integration as a way to give agents analytical insights drawn from BigQuery, and it describes connecting agents with BigQuery so that analytical data becomes part of their workflows.